**We moved to adaptive thinking last week and our evals dropped. Can we go back to a fixed thinking budget?**

Yes, if you call Claude Opus 4.6 or Claude Sonnet 4.6. Both still accept extended thinking, the mode with a fixed token budget for reasoning, although it is deprecated on them. To undo the migration in the Claude API, change `thinking.type` from `"adaptive"` back to `"enabled"` and restore `budget_tokens`. With the Python SDK:

```python
import anthropic

client = anthropic.Anthropic()

response = client.messages.create(
    model="claude-sonnet-4-6",
    max_tokens=16000,
    thinking={"type": "enabled", "budget_tokens": 10000},
    messages=[{"role": "user", "content": "What is 25% off $120, plus 8% tax?"}],
)
```

Claude 4.7 and later models don't offer this way back, since they reject `"enabled"`.